**Q: Am I right that "Since We Last Met" in the Claude for Financial Advisors prep doc uses both CRM tasks and email?**

That's correct. The plugin's Miller demo, a fictional sample of `/pre-meeting` output, says that on a real client this part draws open items from the advisor's CRM task list and correspondence from email. The sample presents items in a table with Item, Owner and Status columns. Its three illustrative rows are an umbrella liability quote (Advisor, open, carrier quote received and needing review), a beneficiary update on a rollover IRA (Millers, done 7/18), and 529 options for a new grandchild (Advisor, open, draft comparison ready).